An office manager at an architecture firm starts each morning by pasting Outlook emails, calendar entries and Teams messages into Claude, then attaching files she has downloaded from SharePoint. Her firm runs Claude Desktop on third-party inference, and she asks IT whether Claude could read this material without all the copying.

It can, through a Microsoft 365 connector. When Claude Desktop is deployed on third-party inference, Claude can read the organization's Outlook mail and calendar, OneDrive, SharePoint and Teams data through a connector that the organization registers in its own Microsoft Entra tenant. The IT team picks between two connectors. The remote connector is hosted by Anthropic. The local connector is built into the desktop app. Either one gives Claude access to the kinds of data she has been moving by hand.